**Quick sanity tests for a Zoom Video SDK iOS integration?**

Three are listed as "quick probes" in the Video SDK iOS preflight runbook, which belongs to the partner-built Zoom plugin in Anthropic's knowledge-work-plugins repository. The first probe confirms that token issuance and the join flow succeed once end-to-end. The second confirms that audio and video publish-subscribe operations complete with the expected callbacks. The third confirms that leaving and rejoining works without leaked listener or stream state. The runbook is meant to be used before deep debugging, and these probes are part of that preflight pass.